**Q: Which Claude Tag API calls work on a Slack group direct message?**

Reads work once Claude's use has set it up, but most changes are rejected. The Claude Tag API (beta, Claude Enterprise only) responds as follows:

| Request | Result |
| --- | --- |
| Setup request for one that isn't set up | `400` |
| Setup request with no settings object for one already set up | `200`, as for a read |
| Settings sent in a setup request or an update | `400` |
| Attaching a Claude Tag Bundle | `400` |
| Detaching a Bundle that a person attached | Allowed |
| Removing it | `400` |

A setup request therefore can't add a group direct message to Claude Tag or configure one. The removal `400` has no `error_code` and applies to every organization, so a cleanup job should skip it.